Omar's webinar-captioning service sometimes holds a connection that looks open but has stopped answering. He wants it to notice the silence, hang up and leave no background checks running.

In the Zoom plugin's RTMS (Real-Time Media Streams) bot example, `setupKeepAlive` runs a second timer beside the one that sends pings. Every 1000 ms it measures the time since the last pong, the reply to a ping. If that exceeds `config.keepalive_timeout_ms`, it clears both timers and closes the socket:

```javascript
timeoutCheck = setInterval(() => {
    const timeSinceLastPong = Date.now() - lastPongReceived;

    if (timeSinceLastPong > config.keepalive_timeout_ms) {
        clearInterval(keepAliveInterval);
        clearInterval(timeoutCheck);
        ws.close(1000, 'Keep-alive timeout');
    }
}, 1000);
```

The first 1000 is the check period in milliseconds, and the 1000 passed to `ws.close` is the close code. Both intervals are also cleared whenever the socket's `close` event fires, so they stop however the connection ends.